Priya manages bookings for a community theater. Some time ago she set up a recurring job with Claude on her office computer, and she has just noticed that it has stopped happening. When she tries to send a message through the same feature, nothing goes through either.

Both symptoms come from the retirement of Dispatch in Claude Cowork, which Anthropic announced in its Claude changelog on December 11, 2026. Two things ended with it. Users can no longer send Dispatch messages, and scheduled tasks that were created in Dispatch no longer run on the user's computer. Priya's recurring job was built in Dispatch, so it will not resume there. The changelog points out that Claude Cowork can now run in the cloud, letting people start and check on tasks from web, desktop, or mobile without Dispatch.